**`cost_usd`, `latency_s` and `usage` in eval results**

`cost_usd`, `latency_s` and `usage` are result fields in an eval of a Claude app, recording a case's cost, its latency and its usage data. Certain values in them are almost never real measurements: `$0.00` for `cost_usd`, `0.0` for `latency_s`, and an empty `usage`. The usual explanations are a field-name mismatch, a lookup that failed silently, or a default value that covered up an exception. Such a value is handled as a bug in the runner, the script that executes the cases.